**Beta features are never covered by zero data retention, so Claude's thinking titles aren't either. Correct?**

That's mistaken for this feature. Thinking titles are in beta and are still eligible for zero data retention (ZDR). One condition comes with the eligibility: restrictions apply to Covered Models, so check whether the model you call falls in that group. Titles are the short status lines that the Claude Messages API streams while Claude thinks, requested with `thinking.display` set to `"titles"` and the `thinking-display-titles-2026-12-01` header.

ZDR eligibility is separate from HIPAA readiness. Titles aren't eligible for the latter, and a HIPAA-enabled organization gets a 400 error on any request that sends the titles header.